**`conflict_error`: fix the clash, then resend**

`conflict_error`, returned by the Claude API with HTTP 409, means the request conflicts with a resource's current state. One example is a resource that was modified concurrently. Another is a value that must be unique but is already in use. The order of steps matters: resolve the conflict first, and then retry the request.